**Q: I've just been handed revenue controls for our SOX 404 testing and I'm a bit lost. If I use the sox-testing skill from Anthropic's finance plugin, what will it have me check?**

The Revenue Recognition template in the finance plugin's sox-testing skill, from Anthropic's knowledge-work-plugins repository, sets out five test steps:

1. Verify sales order approval and authorization.
2. Confirm delivery/performance evidence.
3. Test revenue recognition timing against contract terms.
4. Verify pricing accuracy to the contract or price list.
5. Test credit memo approval and validity.

These belong to the `revenue-recognition` control area, which the skill describes as revenue cycle controls (order-to-cash). The skill assists with SOX workflows but does not provide audit or legal advice.